**List a Claude Tag Bundle's allowed and blocked hosts: which endpoint, and what order?**

Call List Bundle Domains in the beta organization part of the Claude API:

```
GET /v1/organizations/claude_tag/bundles/{bundle_id}/domains
```

The response lists the hosts that the Claude Tag Bundle identified by `{bundle_id}` allows or blocks, so both kinds of rule come from this one endpoint. Results are sorted by `created_at` with the newest first. The Bundle Domain (a single allow or block rule) created most recently appears at the top, and the oldest comes last.